**Isn't the point of a tool like Legora to take over the lawyer's judgment calls?**

That isn't how Legora or Anthropic describes it. Anthropic's customer story on Legora, which uses Claude across its legal platform, says the approach supports lawyers by removing friction from routine tasks, not by replacing their judgment, so they can focus on strategy and client advocacy. Legora CEO Max Junestrand described a goal of helping lawyers reduce the workload attached to some specific tasks, enabling them "to review and research with precision, draft smarter, and collaborate seamlessly." The story says these systems enhance lawyers' capabilities while preserving their central role in legal practice.